Small change, a few spawned reviewers; large change, one reviewer pass per file. A lead agent in Claude Managed Agents (beta) can be told where that boundary lies. Its `system` prompt states the condition, such as a change touching more files than three reviewers can cover, and the action, which is to give each file to a reviewer agent. The mechanism for the larger case is a workflow run, and the reviewer's ID appears in `workflows.predefined_agents` of the lead's `multiagent_20261001` config. In the Python SDK that list is `[reviewer.id]`, where `reviewer` is the agent returned by `client.beta.agents.create`.